Reading her LLM gateway's logs, a site reliability engineer sees a Claude Code request rejected with a `400` error, followed at once by a nearly identical request that succeeds. The developer reported no problem.

This is Claude Code's prompt caching fallback. Claude Code appends system context mid-conversation, such as file-change notices, and marks that block with a `cache_control` marker. If a gateway rejects the marked request with a `400` error naming `cache_control`, Claude Code re-sends the request with the marker moved off the block and onto the last conversation message. It keeps the marker there until Claude Code exits.

The billing effect is limited: the block bills as uncached input, while the conversation stays cached. The same handling applies to a custom `ANTHROPIC_BASE_URL` or an override like `ANTHROPIC_BEDROCK_BASE_URL`. To cache the block as well, the gateway has to forward the markers unchanged.